The stored `container.id` in a manual Claude API loop stays valid as the value to send even when a newer response has no `container` field. Update it only when a response supplies a container (the code execution sandbox), and otherwise keep passing the last ID. Requests that use Skills wrap the ID in an object, `container={"id": <id>, "skills": [...]}`.

```python
if response.container:
    container_id = response.container.id
# no container in this response: keep the earlier container_id
```